The flashcard generator at a nursing-exam prep company reaches Claude through the OpenAI SDK, and a small grading script uses a hand-written HTTP client. The team wants every request visible in its monitoring tool without rewriting either one.

OpenTelemetry API tracing on Claude Platform fits, because it covers any client, the OpenAI SDK included. SDK tracing would record nothing here, since its coverage stops at clients that use the Anthropic SDK.

To turn API tracing on, someone with the Admin permission adds a destination in the Claude Console or with the Admin API. The team should confirm its platform first: API tracing is supported on the Claude API, Claude Platform on AWS, and Claude Models on Google Cloud (Anthropic managed).